**Theme sounds without audio files in Claude Code mods**

A Claude Code mod that adds sound to its theme ships no recordings. Instead, it writes out what each sound is made of, as stacked layers of tones and noise, and the Claude Desktop app produces the audio from that description in its Code tab (Claude Code v2.1.329 or later). Three bell notes, for example, are written in JavaScript as one layer:

```javascript
{ wave: 'bell', notes: ['C5', 'E5', 'G5'], step: 0.15, gain: 0.3 }
```

To find other waves and the allowed range of each field, look up `ThemeSound` in the types for your build.